**Q: We picked a bad name for one of our Anthropic service accounts. I assume I can edit `name` in the Terraform config and it gets renamed in place?**

That assumption is mistaken. On the `anthropic_service_account` resource in the Anthropic Terraform provider, `name` cannot be updated in place. Changing it replaces the resource: Terraform destroys the existing service account and re-creates it.

Because a rename is a replacement, deletion protection comes into play. The `deletion_protection` argument defaults to `true`, and while it is `true` Terraform refuses to destroy or replace the service account, an operation that archives it. If you still want the new name, set `deletion_protection` to `false`, apply that change first, and then change `name`.